A suspect batch of castings turns up, and a quality engineer must work out how much is still in the building and how much already went to customers. With the Claude for Manufacturing plugin on Infor M3, part of the answer can be read and part cannot. On-hand lots are read (in `MMS060MI_List`, the lot is the `BatchNumber` field), and so are lots on work orders. The lot on a shipment or on a receipt, however, is not in the output of either M3 call. The plugin therefore treats what shipped or came in by lot as unverified until confirmed. She can use the on-hand and work order lots from M3, but which shipments and receipts carried the batch needs confirming.